Parking meters across a city stop accepting cards, and the vendor's responder is close to her monthly Claude Enterprise ceiling. Last time, the team gave all on-call staff permanently high ceilings to avoid this, and finance objected.

A temporary raise through the Spend Limits API fits better. It gives the responder room while the incident is open and puts things back later. The API is for Claude Enterprise organizations only and needs an Enterprise Admin API key with `read:spend_limits` for reads and `write:spend_limits` for writes.

At incident start, read and record her cap with `GET /v1/organizations/spend_limits/effective`, then lift it with `POST /v1/organizations/spend_limits`. After the incident closes, restore the recorded cap, or delete the override if she had none. Gate the raise on the incident management system: for example, require a live incident ID and check that she is assigned to it before the script writes anything.